The Archive Federation Issuer endpoint in the Claude API is `POST /v1/organizations/federation_issuers/{federation_issuer_id}/archive`. Calling it archives one federation issuer, meaning an external OIDC identity provider that has been registered for the organization. The issuer to archive is identified by the ID placed in the URL path. The caller must authenticate with an OAuth access token carrying the `org:admin` scope, since Admin API keys are not accepted here.